Halfway through migrating a game studio's build scripts, the GitHub token given to the agent's session is about to expire. The developer has a new token and wants to swap it into the session that already exists.

Claude Managed Agents (beta) treats a mounted GitHub repository as a session resource with its own ID, and that resource's `authorization_token` can be rotated. The Ruby SDK takes two steps. First, list the session's resources to find the ID. Then call `update` with the resource ID as the positional argument and the session ID as the keyword `session_id:`.

```ruby
listed = client.beta.sessions.resources.list(session.id)
repo_resource_id = listed.data.first.id

client.beta.sessions.resources.update(
  repo_resource_id,
  session_id: session.id,
  authorization_token: "ghp_your_new_github_token"
)
```

His session has the repository as its only resource, so `listed.data.first.id` picks the right entry.